A materials planner hears that a defect may trace back to one batch of bar stock. The failing parts came from a single job, but she remembers that the same batch fed other jobs earlier in the month.

The `ncr-writeup` skill in Anthropic's Claude for Manufacturing plugin sets the suspect quantity by reasoning outward from the suspected cause, asking what that mechanism could touch. If the cause is one material lot, every part made from that lot is suspect, which may span several work orders and several weeks. If it is one setup with no intervening tool change, the whole run made on that setup is suspect. Only a genuinely one-off event, such as a dropped part or a single mis-load, limits the scope to that one part. In her case, the earlier jobs made from that lot belong in the scope.